**What an eval for a Claude application is made of**

An eval (short for evaluation) answers one question about an application built on Claude: is it working? Teams usually ask this just before they change something, such as migrating to a new model, rewriting a prompt or adding a tool. Having the eval in place first lets them tell afterward whether the change helped.

Three parts make up an eval:

1. **Input examples.** A set of cases to feed the application.
2. **A runner.** Some way to execute the application against each input.
3. **A grading method.** Some way to judge each output that comes back.

The runner is most often a plain Python script. That is a habit and not a rule: a command-line tool, a pytest suite or anything else that suits the project's stack serves as well. The sensible approach is to read how the codebase is already organized and fit the eval into that structure, without bringing in a framework that the project would have to bend around.

Form is secondary to agreement. Two reactions from the application's owner matter far more than whether the runner is a script or a test suite. On seeing the inputs, the owner should recognize them as the cases they care about. On seeing the grades, the owner should agree that they measure the right thing.

The `claude-api` skill's `/claude-api build-eval` command builds evals of this kind, and it sets a specific standard for the result: the eval has to be good enough that it could be used to make deploy decisions.